**When a hook returns `accept` but the MCP server gets `decline`**

A Claude Code hook answering an MCP server's input request can print an `action` and still send `decline`, because one top-level field wins over the `action` in the same output:

```json
{
  "decision": "block",
  "hookSpecificOutput": {
    "hookEventName": "Elicitation",
    "action": "accept"
  }
}
```

The server sees exactly the `decline` that `"action": "decline"` produces. Versions from v2.1.105 up to the v2.1.284 fix disregarded the field. That overriding field in an Elicitation hook's output is `"decision": "block"`.